To find out-of-tolerance clients or tax loss harvesting opportunities, and to create advisor-approved reports, tasks and rebalance sessions, the connector is Black Diamond. Reconciliation status alongside portfolio and performance reporting comes from Envestnet Tamarac. Redtail CRM client records and Orion Connect reporting arrive through Orion Advisor Solutions. Governed portfolio data and analytics spanning public and private markets come from Addepar, and custodial accounts, balances, positions, lots, transactions and alerts come from Schwab. All five are connectors listed for Anthropic's Claude for Financial Advisors plugin.